Turning off a virtual camera in the Zoom Video SDK for Windows takes a single helper call, guarded by a null check. In the Send Raw Video example of the partner-built Zoom plugin (anthropics/knowledge-work-plugins), the code retrieves the video helper from `sdk->getVideoHelper()`, does nothing if no helper comes back, and otherwise runs `videoHelper->stopVideo()`. The example wraps these lines in a function named `StopVirtualCamera()`.

```cpp
IZoomVideoSDKVideoHelper* videoHelper = sdk->getVideoHelper();
if (videoHelper) {
    videoHelper->stopVideo();
}
```